**Reporting in the Quality Supervisor plugin**

Quality Supervisor, a Claude marketplace plugin for Qase, claims a broad range in its listing: coverage gaps, failure triage and root-cause, flakiness vs. regression, release-readiness gating, a visual quality pulse for any period, branch impact analysis with a regression checklist, and the linking of autotests to Qase cases by meaning. This passage covers three of the ways in which it reports.

One route is organized by time. The `reporting-quality-pulse` component builds a "Quality Pulse" report card for a Qase project. The card is visual, delivered as styled HTML, and the user chooses the period it covers. The options are daily, weekly, biweekly, monthly, sprint or a custom date range.

A second route takes in the project as a whole. Running the `/quality-report` command starts a full Quality Supervisor sweep on a Qase project, and the outcome is a consolidated quality report.

The third route begins with a question. The listing calls `quality-supervisor` an autonomous QA quality supervisor for Qase. It sends each quality question to the analysis that suits it, whether coverage gaps, failure triage, flakiness or release readiness, and produces evidence-backed reports.

A team that wants a card summarizing last month would use `reporting-quality-pulse`. A team that wants one report from a complete sweep would run `/quality-report`, and a question such as whether a release is ready falls within what `quality-supervisor` routes. Besides these reporting parts, the plugin includes a `PreToolUse` component that runs before a tool call.